Leila teaches a university course in which student teams build software with AI agents. She is writing a handout and wants the exact names of the tools that deal with a team's shared background, the prompt for an agent and the workspace, as opposed to individual work items.

For the Pathmode plugin, which connects AI agents to a product team's Intent Layer and is listed in the Claude marketplace, there are five such tools:

```
export_context
sync_context
get_agent_prompt
get_workspace
get_constitution
```

Two carry "context" in their names, `export_context` and `sync_context`. One is the prompt tool, `get_agent_prompt`. The remaining two are `get_workspace` and `get_constitution`. Pathmode's listing says agents get strategic context, implementation prompts and workspace strategy context, so Leila puts this group of five on her handout under context, prompt and workspace tools.